Before approving a new tool for his team, an engineering manager named Darius asks a practical question. His developers will soon change table structures on a live system and rethink how data is split across servers, and he wants to know which database topics the tool claims to cover.

The tool is the PlanetScale plugin in the Claude marketplace, which includes database skills for MySQL, PostgreSQL, Vitess and Neki, PlanetScale's sharded Postgres offering. According to the plugin's listing, these skills give Claude deep knowledge of eight areas: schema design, indexing strategies, query optimization, transaction handling, sharding patterns, VSchema setup, online DDL operations and production-safe migration workflows. DDL refers to the statements that define or alter database structure.

Darius can match that list to his plans. Online DDL operations and production-safe migration workflows relate to the live table changes, and sharding patterns relate to splitting the data.